The Claude for Teachers plan is a free Claude for Teams plan for verified educators, and an individual teacher's account moves onto it at verification. It comes with educator-specific terms and a data processing agreement. Usage limits on the plan are higher than on a standard free account. Teachers who belong to a district's Claude for Teachers organization receive the same rolling five-hour and weekly limits as teachers on individual accounts.